**Getting the exact ELA standard, including state versions**

Three values are needed from the standard before an ELA lesson is differentiated: its wording verbatim, its `code`, and its `caseIdentifierUUID`. If the teacher's state is known, the lookup includes it, and any state-specific standard that comes back is carried forward with code and text unchanged. The parameters are:

```
academicSubject="English Language Arts"
jurisdiction="<state>"
```

They are passed to `find_standard_statement`, a tool of the Learning Commons Knowledge Graph, as the first numbered ELA call in the `k12-lesson-differentiation` skill in the anthropics/k12-teacher-skills repository.